**Waiting on approval with work still to do**

Two days ago, data analyst Owen submitted his Claude plugin, a bundle of skills for cleaning survey data, to his organization's library. He has avoided touching it since, and he keeps messaging the reviewer to ask where things stand.

Neither precaution is needed. On Team and Enterprise plans where the organization requires review, a submitter can keep using and editing their own copy while waiting, and can withdraw the submission.

The plugin also shows its status, which is one of three values:

- pending
- changes requested, with the reviewer's note
- published

Owen can check the status on the plugin and read the reviewer's note if changes are requested. He'll get an email when the plugin is approved.